Elif's team ships point-of-sale software for cafés and already has a reviewing agent in `agents/reviewer.md`. She now wants a second Claude agent above it that delegates reviews, without hard-coding the reviewer's ID.

In a file for `ant apply`, the `ant` CLI command that creates Claude API resources from files, the lead agent can name its subagent (the agent it delegates to) by relative path. Her `agents/lead.md`:

```markdown
---
name: Engineering lead
model: claude-opus-5-6
multiagent:
  type: multiagent_20261001
  subagents:
    type: enabled
    predefined_agents:
      - ./reviewer.md
---

You coordinate engineering work. Delegate code review to the reviewer.
```

`ant apply` creates the two in dependency order and fills in the reviewer's real ID. Elif should check her CLI version first. A path under `multiagent.subagents.predefined_agents` or `multiagent.workflows.predefined_agents` needs version 1.40.0 or later, which is higher than the 1.30.0 that `ant apply` itself requires.